**A flagged message comes back without its text**

Sometimes Anthropic can't return the text of a flagged message read through the Safety Cases API. The response shows this with a `null` in `details.content`, and possibly in `details.model` as well. Your own logs of message IDs are then the way to investigate. To learn the reason, read `details.content_unavailable_reason.type`: it's `stored_copy_unavailable` when the stored copy can't be returned, and `not_captured` when a copy was never stored.